**Q: Smallest working Python script that asks Claude a question?**

Install the Anthropic Python SDK with `pip install anthropic`. Then authenticate, either by setting `ANTHROPIC_API_KEY` or by running `ant auth login` with the `ant` CLI. Put this in `quickstart.py`:

```python
import anthropic

client = anthropic.Anthropic()

message = client.messages.create(
    model="claude-opus-5-6",
    max_tokens=1000,
    messages=[
        {
            "role": "user",
            "content": "What should I search for to find the latest developments in renewable energy?",
        }
    ],
)

for block in message.content:
    if block.type == "text":
        print(block.text)
```

Start it with `python quickstart.py`. The `client.messages.create` call sends one request to the Claude Messages API with three arguments: `model`, `max_tokens`, and `messages`, a list holding a dictionary with a `role` and a `content`. The closing loop prints the answer.